If your Python application holds Anthropic credentials in environment variables, the shell you start for the Claude API bash tool should not pass them on to the commands Claude requests. Three variables are involved: `ANTHROPIC_API_KEY`, `ANTHROPIC_AUTH_TOKEN` and `ANTHROPIC_IDENTITY_TOKEN`. Anthropic's example strips them at launch by starting bash through `env`:

```python
unset = [arg for key in keys for arg in ("-u", key)]
["/usr/bin/env", *unset, "/bin/bash"]
```

With `keys` listing those three names, each one gets its own `-u` flag. The second line is the argument list handed to `subprocess.Popen`.